**We point Claude Code at our own gateway with `ANTHROPIC_BASE_URL`. Tool search is on by default for us now, correct? What if the gateway rejects it?**

Correct, as of Claude Code 2.1.304. That version changed tool search to be on by default when Claude Code runs behind a custom `ANTHROPIC_BASE_URL`.

There is a fallback for rejected requests. When the gateway responds with a 400 or a 422, Claude Code retries the request without tool search. Those two status codes are the ones that the 2.1.304 changelog names as triggering the retry.